**Anthropic's twelve example unsafe categories**

Anthropic's example list of unsafe categories names content that a social media platform might have Claude flag. It has twelve entries: Child Exploitation, Conspiracy Theories, Hate, Indiscriminate Weapons, Intellectual Property, Non-Violent Crimes, Privacy, Self-Harm, Sex Crimes, Sexual Content, Specialized Advice and Violent Crimes. The list can be customized to fit specific needs. Adding "Underage Posting," for instance, suits a website that wants to prevent minors from creating content.